**I'm new to message threads. A response didn't match my schema, so I know I have to start over. What goes in the new request?**

Build a new create request, meaning one with `"thread": {"type": "create"}` plus your `system` and `tools`. Its `messages` hold the conversation without the bad response, so the final entry is your own last message. Message threads on the Claude API are in beta, so keep the `message-threads-2026-08-12` header.

Take care if you use the SDK thread helper, because it can keep the mismatched response. Inspect the helper's params: if they end with that `assistant` message, delete it from `messages` before creating the new thread. This is the recovery for responses that stop with `schema_enforcement_failed`, which models later than Claude 5.5 can return.